**Deterministic work at the cost of output tokens only**

For a deterministic operation such as validating a form, the author of an Agent Skill (instructions and resources packaged for Claude) has two choices: have Claude generate the code, or supply finished code. Supplying it is the recommended route, for instance as a file called `validate_form.py`. Claude executes the file via bash, its full source does not have to enter the context window, and tokens are spent just on what it outputs. Bundled executables of this kind are called utility scripts.